**Finding which scan setting changed for a repository in Claude Security**

A repository in a Claude Security scan project has settings such as its branch, the directories that get scanned and the directories left out. The Claude Compliance API (`GET /v1/compliance/activities`) calls these "branch", "base_paths" and "exclude_paths". To see which values were altered, read the `updated_fields` array of the `claude_security_scan_project_asset_updated` activity. Code that parses it should handle two cases: the field is optional and may be missing, and when present it may hold no entries.